A smart-home app lets an agent call the app's own "set thermostat" function. After a brief network blip the conversation freezes for good, even though the app shows that it has reconnected.

The cause is that the Claude Managed Agents SSE event stream has no replay. The agent emitted an `agent.custom_tool_use` that needed a `user.custom_tool_result` from the client. The client disconnected, the session went idle, and after reconnecting the client never resolved the call, which deadlocks the session. The same happens with a pending `agent.tool_use` or `agent.mcp_tool_use` whose `evaluated_permission` is `ask`, since those wait for a `user.tool_confirmation`.

To avoid it, open `GET /v1/sessions/{id}/events/stream` on each reconnect, fetch `GET /v1/sessions/{id}/events`, dedupe by event ID, and then send the resolution that is still outstanding.